`run_turn` in `merchant_agent_sdk` (the merchant agent's Claude Agent SDK runtime in anthropics/commerce-agents) takes over grounding for what the package README calls earlier models. It performs the reads that the grounding rules require and appends their results to the message. If a change request finishes with nothing staged, it sends the staging reminder as a second pass. Closing the turn is handled by a hook: with an earlier model, a post-tool-batch hook ends the turn on its chips, and on an older CLI the model writes a closing line instead.